The search tool in Anthropic's DeepResearch Bench II evaluation harness cut any query longer than 120 characters at the last whole word and told the agent it had done so. The cut hit 57% to 59% of searches by pre-release Claude Fable 5.2, 49% by Claude Sonnet 5.5, and 26% to 31% in the Claude Opus 5.5 and Claude Fable 5.1 settings. Follow-up runs on November 6 and 7, 2026, compared cutting long queries with refusing them. The gap between Fable 5.2 at `high` effort and Opus 5.5 did not change measurably.